**The spend cap is handled. Now product wants custom messages for more Claude API error codes. What's the process?**

Start by learning which codes are possible. The doc comment on the SDK method you call lists the class or constant for every code that method can return, and the `ErrorDetails` entry in the API reference has the complete list of codes. Next, write one branch per code, using its class or constant, which is named after the code (in Python, `enforced_spend_limit_reached` becomes `anthropic.EnforcedSpendLimitReachedError`). Place each new branch above any broader one, such as a branch for an HTTP status or the general `APIStatusError`. A broader branch placed earlier would catch the error first. These code-class branches don't catch error events in a started stream.